Seconds after launching a memory cleanup for a real-estate listing assistant, the developer realizes she selected the wrong batch of conversations and wants to stop the job. It is a dream, the asynchronous Claude Managed Agents job (research preview) that rebuilds a memory store from an existing store and past sessions. The Python SDK stops it with one call:

```python
client.beta.dreams.cancel(dream.id)
```

A dream in `pending` or `running` switches to `canceled` immediately. The outcome differs for other states. Repeating the call on a dream that is already `canceled` is an idempotent no-op, so a retry or a double-clicked stop button does no harm. If the dream has reached `completed` or `failed`, the request returns 400, and her stop handler should treat that as a job that had already ended.